Whether a Claude model follows the older or newer rules for schema-constrained output depends on its version number. Anything at 5.5 or below follows the older rules, so Claude Fable 5.2 qualifies, and so does Claude Haiku 5.5, which sits exactly at the cutoff. Claude Mythos Preview is included by name. The differences touch responses, schema rules, complexity limits and schema caching. Anthropic describes this set of behaviors under the title "Structured outputs on Claude 5.5 and earlier."